**Q: A while back I set `CLAUDE_CODE_DISABLE_NONESSENTIAL_TRAFFIC`. Could that be why Remote Control isn't available in Claude Code?**

Yes. That variable turns off feature-flag evaluation, and with it set, Remote Control (continuing a local Claude Code session from claude.ai/code or the Claude mobile app) is unavailable. `CLAUDE_CODE_DISABLE_FEATURE_FLAGS` has the same effect. The fix is to unset the variable wherever it was defined. Look in two places: your shell environment, and the `env` block of a `settings.json` file. For the shell, run:

```bash
unset CLAUDE_CODE_DISABLE_NONESSENTIAL_TRAFFIC
unset CLAUDE_CODE_DISABLE_FEATURE_FLAGS
```

If the variable appears in a `settings.json` `env` block, remove it from there too.